An in-house counsel receives a counterparty's draft trading agreement and has to compare it, clause by clause, with the positions her firm normally accepts. She has several more agreements waiting behind it.

Anthropic's guide "The AI investment firm" describes Claude doing this comparison for legal teams at investment firms. Claude checks trading and deal agreements against the firm's playbook, flags the places where an agreement deviates from it, and drafts redlines, meaning marked-up edits to the text. She does not have to build the review from nothing: Anthropic's open-source legal plugin for Claude and Claude Code includes a ready-made command for it. The outcome that the guide names for counsel is that they can spend more of their time on negotiation.